**Q: So this is odd. Claude Desktop lists my extension as installed, but none of its tools show up. Did I miss a step?**

Possibly, but restart Claude Desktop first, since a restart refreshes the extension registry. If the tools from your desktop extension (a packaged local Model Context Protocol server) are still missing, go to Settings > Extensions and click the extension to review its settings. Look for required fields that were left empty, and confirm that any API keys or authentication credentials were entered correctly. When the trouble is in the configuration and the extension takes file paths, also make sure each path points to a directory that exists and that you have access to.